**Q: Small team, no appetite for polling. What's the lowest-effort way to notice that a customer unlinked us from Linked billing?**

React to refusals. Anthropic doesn't notify your app when a customer unlinks, but new requests that bill that customer are refused afterward. When a request billed to a customer is refused, do two things in order: find the cause of the refusal, then check whether the customer is still linked by calling `GET /v1/user_profiles/{id}` with their user profile ID. After an unlink, such a request gets `403 user_profile_billing_not_authorized`, and one sent with the customer's access token can get `401 authentication_error` instead.

Linked billing belongs to Claude Platform OAuth, a beta whose behavior can change and that might not suit production use.